Keeping a service available while one of its components is failing is the job of circuit breakers, retry logic and graceful degradation patterns. Because failures are isolated, trouble in a single service stops there and does not spread across the whole system. A brittle system that had to go fully offline for updates can in this way become one that gains strength from controlled failure and continuous improvement. The word for such a system is "antifragile" in Anthropic's Code Modernization Playbook, which credits modern architectures with these resilience gains.